**Q: If something throws halfway through a file upload from Claude, do I just let the exception bubble up?**

Only for protocol errors that you intend to send. In the handlers for the first and second calls of an upload (`firstCall` and `secondCall` in TypeScript, `first_call` and `second_call` in Python), throw errors such as `-32602` deliberately. Turn every other exception into a `complete` result with `isError: true` and a generic message. In Python with `mcp` 2.3.0, the `try` block around those handlers ends like this:

```python
except MCPError:
    raise
except Exception:
    return {
        "resultType": "complete",
        "isError": True,
        "content": [{"type": "text", "text": "The tool failed. It might have done part of its work."}],
    }
```

Log the error's type and leave out its text, which can hold a URL. Uploads rely on the experimental `io.modelcontextprotocol/files` MCP extension.